**Q: A teammate asked me to script our organization's "external keys" in Go. Do I use the API keys service for that?**

No, external keys have a service of their own. In the Anthropic Go SDK, use `client.Beta.Organization.ExternalKeys`, a beta service that is separate from `client.Beta.Organization.APIKeys`. Its endpoints sit under /v1/organizations/external_keys, and it offers six methods:

- `New` creates an external key.
- `Get` retrieves one by ID.
- `Update` modifies one by ID.
- `List` returns a page of them.
- `Delete` removes one by ID.
- `Validate` validates one by ID.

An external key is represented by the Go type `anthropic.BetaExternalKey`, whereas an API key is an `anthropic.BetaAPIKey`.